Giving all of Claude Code's end-of-session hooks more time, without editing each hook's configuration, takes one environment variable at launch:

```bash
CLAUDE_CODE_SESSIONEND_HOOKS_TIMEOUT_MS=5000 claude
```

The number counts milliseconds, so `5000` means 5 seconds. It overrides the overall `SessionEnd` budget, and in Claude Code v2.1.268 and later every `SessionEnd` hook lacking its own `timeout` adopts it as well. Earlier versions applied `CLAUDE_CODE_SESSIONEND_HOOKS_TIMEOUT_MS` to the budget alone.